**Every load-test call fails with an OAuth challenge**

An MCP Inspector load test in which all calls fail, with an OAuth challenge listed under `errorMessages`, points to a tool that requires scopes the session doesn't hold. Calling the tool once with an ordinary `tools/call`, without `--load`, grants those scopes, and the tool can then be loaded. This preliminary call is necessary because a load run never prompts for OAuth step-up.